**A note to a colleague who is taking over the agent server**

You will be operating self-hosted Claude Managed Agents, so start with access. An organization requests it through its Anthropic account team. Ours already has it, which means you sign in to the Claude Console and switch to our organization.

The feature to understand in your first week is dynamic workflows, which is in beta. When an agent faces a large task, it can write a script that starts many agents and then combines what they return. Our server executes that script in the background, and the execution is called a workflow run.

Nobody has to opt in. A self-hosted server has dynamic workflows on by default, and every agent whose multiagent type is `multiagent_20261001` has them unless its own definition turns them off. Such an agent may begin a run even though no one asked for one.

Two consequences matter to you as the operator.

The first concerns where the script executes. It runs inside the server's process and is the only agent-written code that does. An interpreter denies it files, the network, other programs, environment variables, credentials and other sessions, but that interpreter has no sandbox around it. Leaving the feature on is appropriate only for an organization that accepts agent-written code running outside a sandbox.

The second concerns downgrades. Once a single workflow run has happened, even a failed one, releases that predate dynamic workflows can't start on the database. Returning to one of them requires restoring a backup from before that first run, and the changes made since are lost. Turning dynamic workflows off is how you prevent a first run on a database that hasn't had one.